**Restricting where members get Claude Code plugins**

To control which catalogs people in an organization can install Claude Code plugins from, an administrator works at the level of the marketplace source, for example the GitHub repository or directory behind a marketplace. Sources can be approved by listing them as allowed, or shut out by listing them as blocked. Both approaches are configured in managed settings, as an allowlist or a blocklist of marketplace sources. A marketplace's name does not reveal what each plugin inside it does, so individual plugins still need review before installation.